**I'm new to the Zoom Video SDK on React Native. Should each component subscribe to the SDK events it needs whenever it happens to render?**

The partner-built Zoom plugin in Anthropic's knowledge-work-plugins GitHub repository advises against spreading subscriptions around like that. Its Event Handling Pattern example for the React Native Video SDK says: "Attach listener(s) early and route all event types through a centralized state handler." A listener is the code that receives the SDK's events, and the centralized state handler is one shared place that every event passes through, whatever its type. So you set up the listeners early, and session, user, chat and recording events all go to that one handler.